**How to create an Agent Skill by describing it, and what to compare it with**

An Agent Skill is a reusable capability for Claude whose instructions sit in a file called SKILL.md.

**Step 1. Describe what you want.** From your description, Claude generates the folder structure, formats the SKILL.md file and bundles your resources.

**Step 2. Look at the header.** Anthropic's example skill, internal-comms, is a useful reference. Its SKILL.md begins with a block between `---` lines that holds `name`, `description` and `license`. The `description` says both what the skill is and when Claude should use it.

**Step 3. Look at the body.** The example continues with Markdown sections titled "When to use this skill", "How to use this skill" and "Keywords". The middle one reads:

```
## How to use this skill
To write any internal communication:
1. **Identify the communication type** from the request
2. **Load the appropriate guideline file** from the `examples/` directory:
- `examples/3p-updates.md` - For Progress/Plans/Problems team updates
- `examples/company-newsletter.md` - For company-wide newsletters
- `examples/faq-answers.md` - For answering frequently asked questions
- `examples/general-comms.md` - For anything else that doesn't explicitly match one of the above
3. **Follow the specific instructions** in that file for formatting, tone, and content gathering
If the communication type doesn't match any existing guideline, ask for clarification or more context about the desired format.
```

**Step 4. Notice how the example divides the work.** SKILL.md holds the procedure, while four guideline files hold the instructions on formatting, tone and content gathering. Three of the files serve a specific type of communication, and `examples/general-comms.md` takes whatever else doesn't explicitly match them. The last line covers a type with no matching guideline by having Claude ask about the desired format.